**Claude use among Syracuse University's leadership**

Syracuse University's leadership team has 139 members, and 123 of them are active Claude users, according to Anthropic's case study on the university. The case study presents this as evidence that adoption reached the top of the organization as well as students, faculty and staff, all of whom received Claude licenses in October 2025.